**How to approve or deny a waiting tool call with the Python SDK**

These steps apply to Claude Managed Agents, which is in beta, when a tool call has been paused for your approval.

1. Learn that the session is waiting. You can read the session event stream, or subscribe to webhooks to be notified when a session pauses for input.
2. Read `stop_reason.event_ids` on the `session.status_idle` event whose `stop_reason.type` is `requires_action`. That event is emitted when calls are still pending and the session has nothing else to do.
3. Pick out the IDs of calls whose `evaluated_permission` (the outcome of the permission check) is `ask`. The list can also hold custom tool calls that are waiting for a custom tool result.
4. Send a `user.tool_confirmation` for each `ask` call.

```python
# Approve
client.beta.sessions.events.send(
    "sesn_011CZkZAtmR3yMPDzynEDxu7",
    events=[
        {
            "type": "user.tool_confirmation",
            "tool_use_id": "sevt_011CZkZbMpR8aS3Wtv5Yq2Ln",
            "result": "allow",
        },
    ],
)

# Refuse, with a reason
client.beta.sessions.events.send(
    "sesn_011CZkZAtmR3yMPDzynEDxu7",
    events=[
        {
            "type": "user.tool_confirmation",
            "tool_use_id": "sevt_011CZkZcNqT9bT4Xuw6Zr3Mo",
            "result": "deny",
            "deny_message": "Do not create issues in the production project. Use the staging project.",
        },
    ],
)
```

The first argument is the session ID, and each `tool_use_id` is the ID of a tool-use event. The filter in step 3 matters because confirming an event whose `evaluated_permission` is anything other than `ask` returns a 400 error. Calls that the server denied under the `auto` policy fall in that group, and a client has no way to override them.

In a session with async tools, `session.status_idle` might never arrive, so respond from the tool-use event itself.